**Shortening the time each step takes in Office**

When a file carries a large used range (the cells out to the last cell of a sheet) or heavy formulas, Office spends longer on every step it runs. Shrinking that range and lightening the formulas cuts the time down. The gain matters for Claude for M365, because Claude hands Office one step at a time and waits on the result. Lighter files therefore give faster responses during a Claude for M365 session.